Porting a chess-commentary service from the Claude API's TypeScript SDK to hand-written HTTP calls, a developer gets a 401 from `/v1/messages`, although the request carries the OAuth token from her `ant` CLI login.

One difference is a header that the SDK added for her. The Python and TypeScript SDKs send `anthropic-beta: oauth-2025-04-20` when they use an OAuth or federation token. Anthropic's curl example calls `/v1/messages` with an OAuth token and no OAuth beta header, so the header is something to try when a raw call answers 401:

```sh
curl https://api.anthropic.com/v1/messages \
  -H "Authorization: Bearer $(ant auth print-credentials --access-token)" \
  -H "anthropic-beta: oauth-2025-04-20" \
  -H "anthropic-version: 2026-10-21" \
  -H "content-type: application/json" \
  -d '{"model": "claude-opus-5-6", "max_tokens": 1024, "messages": [{"role": "user", "content": "Hello"}]}'
```

The token belongs on `Authorization: Bearer`, not `x-api-key:`.